`validate-gtm-output` is the skill included in the GetWhys plugin for Claude. It grounds go-to-market (GTM) work in four kinds of GetWhys material: real buyer interviews, personas, brand voice, and messaging frameworks. The skill's own description sets a broad scope, saying "Use for ANY GTM task or question" and naming marketing, sales, product, and customer-facing work as covered areas.